A hobbyist with a home server wants his tunnel settings to remain after a restart, and he keeps the project in Git, so he does not want secrets committed by accident.

The `/create-docker-mcp-tunnel` command from the mcp-tunnels plugin covers both points. It creates `config` and `data` subdirectories in the deployment directory (`$DIR`) and stores `TUNNEL_DOMAIN` and `TUNNEL_TOKEN` in a `.env` file. Docker Compose auto-loads that file, and it survives reboots, unlike a shell `export`.

```bash
mkdir -p "$DIR"/{config,data}
chmod 600 "$DIR/.env"
printf '.env\ndata/\n' > "$DIR/.gitignore"
```

The `chmod 600` locks the file down. The `.gitignore` excludes `.env` and the whole `data/` folder, which is where the sensitive private keys `tls.key` and `ca.key` live.